# Rules for what a client sends to a session on self-hosted Claude Managed Agents

A client drives a Claude Managed Agents session by creating it, sending events to it, and updating it. A self-hosted server applies four rules to this traffic that code written for the hosted service may break. All four are enforced with a `400` error.

**Rule 1: state the task as a message.** Session outcomes are a hosted feature that the server lacks, and defining one is rejected. The description of the task belongs in a `user.message` event. Dreams are missing as well, but those requests return `404`, and the fix is to remove the calls from the client.

**Rule 2: confirm one tool call per request.** A `user.tool_confirmation` event travels alone. Placing it beside a second confirmation, a message, or a tool result causes the rejection. A user who approves three tool calls and adds a comment thus needs three confirmation requests, with the message sent apart from them. Sessions with async tools are exempt from this limit.

**Rule 3: send nothing new to a paused agent.** While an agent is paused, the server refuses new sessions, messages, and tool confirmations. A client can recognize the pause from an open session, whose `status` field (`Status` in C# and Go) holds an object during that time in place of the usual string.

**Rule 4: treat forwarded metadata as write-once.** Some servers forward session metadata keys in order to get short-lived gateway tokens. Where that is the case, those keys are supplied in the request that creates the session. A later update is refused whether it adds such a key, alters it, or deletes it.